A pass-or-fail report with evidence attached is the last stage of a short chain in Claude Code. Before the report comes a run of the test suite, a reading of the diff, and a check that none of the tests were loosened merely to get a passing result. Packaged together as a reusable procedure that runs after Claude finishes a change, these four steps make up a verification skill.